A chart saved as an image and a user manual saved as a PDF can both be passed to the Claude API as input, and each type has limits to respect. Whether the chart's format is accepted, how large it may be, and how resolution and token cost work are questions for the Vision documentation. What the API can do with the manual, and within which limits, is answered by the PDF Support documentation.